**Q: How big is the proxy config for a Claude MCP tunnel? I'm bracing for pages of YAML.**

The whole file in the MCP tunnels quickstart (research preview on Claude Platform) has four top-level keys. Saved as `config/mcp-proxy.yaml`, with your own domain substituted, it reads:

```yaml
listen_addr: ":8080"
tunnel_domain: abcd1234.tunnel.anthropic.com
tls:
  cert_file: /data/tls.crt
  key_file: /data/tls.key
routes:
  echo: http://hello-mcp:9000
```

`tunnel_domain` takes the domain shown for your tunnel in the Claude Console, `tls` points at the server certificate and key, and `routes` holds one entry, `echo`, for the sample server. The `mcp-proxy` container sees the file under another name through a read-only mount:

```yaml
- ./config/mcp-proxy.yaml:/etc/mcp-gateway/config.yaml:ro
```